**Which plans had the Cowork side panel at announcement**

Ultra, Max, and Team were the plans with access, and Pro was in the middle of a rollout, when Anthropic announced the Cowork-based side panel for Claude in Chrome. In Anthropic's words, the new side panel "is available on Ultra, Max, and Team plans and is rolling out to Pro." That panel places the user in a Claude Cowork session when opened.